An engineering lead, Sofia, had to explain to her team why the Model Context Protocol (MCP) worked a certain way and what had changed lately. She had been scrolling old chat logs for clues.

The records are kept elsewhere. SEP-994 (created 2025-07-17), MCP's communication practices proposal, says all MCP decisions are documented publicly and assigns each kind a home. Technical decisions are recorded in GitHub Issues and in SEPs, the project's numbered proposal documents. Governance decisions use those same two places. Changes to the specification appear in the changelog on the MCP website. Changes to process are written up in the community documentation. For her two questions, Sofia should search Issues and SEPs for the technical reasoning and read the website's changelog for what changed in the specification.